**Writing an interface around our Claude calls in C#. What goes into `client.Messages.Create`, and what type comes out?**

It takes a `MessageCreateParams` instance and returns `Task<Message>`, so awaiting it leaves you with a `Message`:

```csharp
using Anthropic;
using Anthropic.Models.Messages;

AnthropicClient client = new();

MessageCreateParams parameters = new()
{
    MaxTokens = 1024,
    Messages = [new UserMessageParam { Content = "Draft a release checklist" }],
    Model = Model.ClaudeOpus5_6,
};

Message message = await client.Messages.Create(parameters);
```

That signature is one case of the general rule in the Anthropic C# SDK. You describe a request by building an instance of a `Params` class, you pass it to the client method that corresponds to it, and the response is deserialized into a C# class when it arrives. Binary-response methods differ on the output side: `client.Files.Download`, for example, returns `HttpResponse`.